**Q: I figured that stopping the container killed the runaway command for good. Our Compose stack for self-hosted Claude Managed Agents is back up after a full disk, so am I finished?**

Not yet. If an agent's command filled Docker's disk, that command can run again. Interrupt its session immediately after you restart PostgreSQL and bring the stack up.

Next, free more disk space. Copy the files that you need, archive the sessions that you've finished with, and export `COMPOSE_PROJECT_NAME` if the project name is custom. Then run this from the directory that holds `docker-compose.yml`:

```bash
docker compose exec sandbox cma-clean-workspaces now
```

It permanently deletes the volumes of sessions that are archived or past the idle limit.